**Q: As I understand it, business-pulse can't work out a weekly cash change from Zoho Books alone, because there's no balance history to query. True?**

True. The business-pulse skill in Anthropic's Small Business plugin says there is no history endpoint for this data, so the week-over-week delta either relies on the figure stored from the prior pulse or is omitted.

The current balance is available. The skill calls `list_bank_accounts` with `filter_by=Status.Active`, passing the `organization_id` that every Zoho Books call requires, and sums `current_balance` across bank and cash accounts. The `bcy_balance` field holds the same figure in the base currency.